# How to connect Claude Code on your own machine to Claude Models on Google Cloud (Anthropic managed)

These steps use a Google account to reach the Claude API that Anthropic runs through your Google Cloud project. Before starting, have Claude Code v2.1.307 or later, a project with the account setup finished, the project ID, and the workspace ID (the value starting with `wrkspc_`). Signing in with a Google account also requires the gcloud CLI, which a service account key file would not.

**1. Create Application Default Credentials.** Run the command below and choose the Google account that holds `roles/claude.user` on the project.

```bash
gcloud auth application-default login
```

Unset `GOOGLE_APPLICATION_CREDENTIALS` if it has a value. As long as it is set, Claude Code reads the file it names and ignores what this command saved.

**2. Edit the user settings file.** Add three variables to the `env` block of `~/.claude/settings.json`, creating the file if it is missing, and substitute your own IDs.

```json
{
  "env": {
    "CLAUDE_CODE_USE_ANTHROPIC_GOOGLE_CLOUD": "1",
    "ANTHROPIC_GOOGLE_CLOUD_PROJECT": "my-project-id",
    "ANTHROPIC_GOOGLE_CLOUD_WORKSPACE_ID": "wrkspc_01ABCDEFGHIJKLMN"
  }
}
```

If only one shell or one CI job should use this provider, set the three variables in that environment instead of in the file.

**3. Check the provider.** Start `claude`, run `/status` at the prompt, and look for `on Google Cloud` in the `API provider` line.

**4. Send a test prompt.** Getting a reply confirms that both your credentials and your IAM role work.